A membership coordinator at a trade association wants to send a follow-up note to people who missed a Zoom webinar. Her colleague's script must first find the earlier runs of the webinar and then pull the no-shows.

Two endpoints are involved, and the granular-scopes reference in the Zoom plugin of Anthropic's knowledge-work-plugins repository gives each its own granular OAuth scope, the permission string listed for an API endpoint. According to the reference, Get webinar absentees uses `webinar:read:list_absentees`, and List past webinar instances uses `webinar:read:list_past_instances`. Both come with `:admin` and `:master` variants:

```
webinar:read:list_absentees
webinar:read:list_absentees:admin
webinar:read:list_absentees:master
webinar:read:list_past_instances
webinar:read:list_past_instances:admin
webinar:read:list_past_instances:master
```

The absentee endpoint's name begins with "Get", but its scope uses `list_absentees`, so her colleague copies the string from the table instead of guessing it from the name.